**I'm new to this. I paged through all of List Bundles and I still think one is missing. Is my pagination broken?**

Your pagination may be fine, because List Bundles isn't a complete inventory. A Claude Tag Bundle is a named set of access, for example connectors and repositories, and some Bundles are managed by Claude Tag itself. One example is a Bundle that Claude Tag creates for a channel. The Claude Tag API (beta, Claude Enterprise organizations only) leaves those managed Bundles out.

You should still read every page of the list during an audit. Even after the last page, the Bundles that Claude Tag manages won't be in your results, so don't report the list as covering every Bundle in the organization.